To silence machine-made changes, a developer at a concert-ticketing site copied the service name from one automated record and excluded that exact string from the security alerts. A code reviewer asks what happens if the string is different someday.

The reviewer has a point. New values can appear in the fields of Security posture activities from the Compliance API Activity Feed, so a filter tied to one `actor.service` value could let an automatic change through as if a person had made it. Identify automatic changes by `actor.type` instead, as Anthropic's sample rule for accepted risks does:

```sql
type == "org_security_control_attestation_updated"
AND status == "accepted_risk"
AND actor.type != "system_actor"
```

Here `system_actor` marks the automatic changes, such as an attestation (a statement recorded about a security control) that ended as `lapsed` while keeping its `status`. The developer removes the `actor.service` condition from the SIEM (security information and event management) rules.